**Reference: how an MCP tunnel's page changes the compromise response in Claude Enterprise**

The labels on a tunnel's page in **Organization settings > Tunnels** determine which compromise steps apply, so note them before archiving.

| The page shows | Effect on the response |
|---|---|
| **Beta** badge, **Beta token**, or no **Connect tokens** section | Begin with the research preview tunnel response, unless it sent you on to the standard one. |
| Banner "This is a beta tunnel." | The Owner skips token revocation after archiving. |
| "Use connect tokens for this tunnel" or a **Beta token** | If a cluster or host could be exposed, check each tunnel after archiving and before going on. |
| **Tunnel token** with a value you can show | Treat it like "This is a beta tunnel." |
| **Tunnel token** that can only be rotated | Treat it like a **Beta token**. |

A **Tunnel token** takes the place of the banner or **Beta token** in organizations without access to MCP tunnels.

Two details of the check do not depend on labels. If an Owner's account could be compromised as well, it is secured first and each tunnel is then checked. A tunnel that needs checking on a release earlier than 3.0.0 goes to the Anthropic account team with a request for the check, and no certificate is revoked until then.

Where revocation applies, it is a separate action, since archiving revokes nothing. The Owner finds the archived tunnel by setting **Status** to **All** and revokes each token listed under **Setup tokens** and **Connect tokens**.